**Quotes in an `sshHostCommands` `command`**

In Claude Desktop, the `command` field of an `sshHostCommands` entry names the program that creates a remote machine. If the program's path contains a space, put the path in single quotes:

```json
"command": "'/opt/Acme Tools/acme-dev' create"
```

Two limits apply. Quotes, whether single or double, require Claude Desktop v4.16336.0 or later. They also work only around the program's path, so they can't be used to quote an argument. The path in the example is a placeholder.